The clinical-note-extract skill in Anthropic's anthropics/healthcare repository gives three family-history examples of its assertion axes, written here in the order presence/temporality/experiencer. "Mother with breast cancer." is present/current/family_member. "No family history of early CAD." is absent/current/family_member. "Father may have had Huntington's." is possible/historical/family_member. Each sets `experiencer` to `family_member`, while `presence` and `temporality` vary with the wording.